# Worked example: rebuilding `data/` on a two-host Docker Compose MCP tunnel with no backup

A team runs a Claude Enterprise MCP tunnel with Docker Compose on a first host and one added host. Both lost all of `data/`, and no current backup exists. The install uses a certificate authority (CA) that the setup component created, and the team has a new connect token. A research preview tunnel would need release 3.0.0 or later for these steps.

**Create the directory.** In each host's deployment directory:

```bash
sudo install -d -m 0700 -o 65532 -g 65532 data
```

**Store the connect token.** The team stores it again and doesn't start the stack yet.

**Certificates on the first host.** A setup-created CA calls for running setup with a new setup token, which is also the rule whenever setup needs a token to add its CA and has no valid one. An Owner creates the token under **Setup tokens**, and the operator pastes it at this prompt:

```bash
(
  printf 'Setup token: '; read -rs API_TOKEN; echo
  export API_TOKEN
  docker compose run --rm -T -e API_TOKEN setup </dev/null
)
```

The log ends with `init completed successfully`.

**Certificate on the added host.** The operator copies it from the first host. Running setup here could add a second CA to the tunnel and replace this host's certificate.

**Finish.** The team creates both containers again, unless switching to a CA that setup added already did so. An Owner revokes the old connect token because it was replaced.

**Variations.** With its own CA, the team would copy that CA in on the first host. With its own server certificate, it would copy that certificate in on each host.